Anders, a veterinary researcher, ran his five test tasks in Claude twice in a row, in two new chats with the same prompt. Four items matched, but the third passed in one table and failed in the other. He started hunting for a cause and considered deleting the table he liked less.

Lesson 38 of the Claude Academy course AI Fluency for Scientists (beta) explains how to read this. Nothing changed between the two runs of the benchmark, so any item that changed is noise; Claude doesn't give exactly the same answer twice. The third item's flip is therefore noise. Anders should keep both tables. Together they are his baseline for the next time a new model comes out.